**Q: New to this. I oversee several portfolios. Is Claude for Financial Services only for researching single companies?**

No, portfolio management is also a common use case. Claude for Financial Services monitors positions across portfolios and tracks performance against benchmarks, so it fits someone responsible for more than one portfolio. The solution includes Claude Enterprise with specialized capabilities for financial analysis and gives access to essential data sources through a unified interface. One limit applies to how you use it: Claude for Financial Services is built for research and analysis, not investment advice.